The volunteer who hosts a theatre's prop-inventory server on a shared VM wants any new containers kept unprivileged, and he would rather not work out the right options from scratch.

The reference Docker Compose file for MCP tunnels on Claude Platform (research preview) already does this for its three stack services, `setup`, `cloudflared` and `mcp-proxy`. Each uses an image pinned by SHA-256 digest and carries these settings:

```yaml
user: "65532:65532"
read_only: true
security_opt:
  - no-new-privileges:true
cap_drop:
  - ALL
```

In order, they run the container as a non-root user, make its filesystem read-only, disable privilege escalation and drop all Linux capabilities. The optional `hello-mcp` sample service has none of these lines. The file is one reference approach, and he remains responsible for adapting it to meet his organization's security requirements.